The shopping agent in the open-source Claude for commerce blueprint renders UI components in the conversation to show products, comparisons, plans, order status, and the cart. It draws on your own order and policy systems to answer questions about orders, delivery, returns, and policies. The agent also remembers what a customer asks it to remember and applies that in later sessions.